A paralegal has just installed a legal plugin and wants to check a project's dependencies for license problems right away. In the ip-legal plugin of Anthropic's claude-for-legal repository, that check is the `oss-review` skill, and it has a precondition. Before scanning anything, Claude is told to read the practice profile at `~/.claude/plugins/config/claude-for-legal/ip-legal/CLAUDE.md`. If the file is missing or still contains placeholders, the instruction is to stop and run:

```
/ip-legal:cold-start-interview
```

The profile supplies three things the review needs: who owns open source (OSS) review on the team, often engineering with legal sign-off; the escalation routing for copyleft obligations; and the work-product header to prepend to the memo. If her team has uploaded an OSS policy, Claude reads that as well, since it is the source of truth for which licenses are accepted, which trigger review and which are banned.